An MCP client can keep polling a task whatever the outcome of a write or a cancellation request, so its behavior does not hinge on those operations' results. For that reason SEP-2663 (the Model Context Protocol Tasks Extension, created 2026-04-27, Final and retained as a record of the accepted design rather than the current specification) lets two methods be eventually consistent: `tasks/update` and `tasks/cancel`. Task creation gets no such allowance and must be strongly consistent.